A consultancy sells an invoice-sorting tool to clients who each run on a different cloud. One uses AWS, another Google Cloud, a third Microsoft. The lead developer wants Claude's answers to arrive in a fixed JSON shape for all of them and asks whether the capability is experimental anywhere.

The feature in question is structured outputs, which make Claude's response follow a JSON schema sent with the request. Its status is stable on each of these platforms:

- Claude API
- Amazon Bedrock
- Amazon Bedrock (bedrock-runtime)
- Claude Platform on AWS
- Claude Models on Google Cloud (Anthropic managed)
- Claude Models on Google Cloud (Google managed)
- Microsoft Foundry

All three clients are therefore on clouds where structured outputs are listed as stable, and the Google Cloud client is covered under either management arrangement.